After a color, bleach, lash, nail, wax or other salon service, a client may write in about burning, itching, swelling, a rash, blisters, sore eyes or trouble breathing. Beauty Salon CRM by MakeBox, a Claude marketplace plugin for hair, nail, lash and barber salons, sets aside a component to handle a client in that situation, under the name client-had-a-reaction.